**Many separate conversations, one identical prefix**

Consider a support bot on the Claude API whose independent chats all open with the same system prompt and tools, and which pays for those tokens on every request. The remedy is prompt caching. The developer begins with the automatic mode, and because so many unrelated conversations share the static prefix, then sets an explicit breakpoint on it. Prefix layers that change at different rates would also justify that breakpoint. If some per-request value appears above it, the caching is defeated, and the fix is to relocate that value into the user turn.